Three pieces make up the Amazon Bedrock (`bedrock-runtime`) ID of a Claude model that predates the 4.6 generation: `anthropic.` at the start, the model's name, version and snapshot date in the middle, and `-v1:0` at the end. A request also needs an inference profile prefix, for example `us.` or `global.`, ahead of all three. The general format is `anthropic.claude-{name}-{major}-{minor}-{YYYYMMDD}-v1:0`, and Claude Haiku 4.5's ID under it is `anthropic.claude-haiku-4-5-20251001-v1:0`.